**Q: Two odd results from TRES Finance: one export returned 200 but ended in ERROR, and another never leaves IN_PROGRESS. What do these mean?**

The tres-report-create skill in the TRES Finance plugin for Claude Code covers both. A 200 trigger followed by `status: ERROR` with "must select exactly one …" or "required …" means the generator needs an extra filter. Find the argument name with `introspect`, fetch valid values from its list query (such as `assetClass` or `internalAccount`), add exactly what is required and re-trigger. A report that stays `IN_PROGRESS` indefinitely points to a missing data prerequisite, such as a commit snapshot. There the skill has Claude tell the user what is missing and suggest an alternative report.